**Can pushing config to Claude Tag interrupt work Claude is doing in Slack right now?**

*New to this, and a PR that tightens guest handling is waiting on me.*

Yes, that PR is the kind to watch. The guest policy sets what Claude does while a Slack guest is present, and a sync that changes it can end Claude's running sessions. On a channel, the change can end sessions in that channel. On a workspace, it can end them in the channels that inherit the policy.

So before you sync with the Claude Tag API (beta, Claude Enterprise organizations only), look through the pending changes for any guest policy change, such as a move to `{"type": "restrict"}`.